A small architecture firm runs its agent stack with Docker Compose. Its drawing archive offers tools over HTTPS, using a certificate from the firm's in-house authority, and the developer wants a search agent to use them.

For self-hosted Claude Managed Agents on Docker Compose, the server must trust that authority before the archive's Model Context Protocol (MCP) server, its source of agent tools, is allowed. If `.env` already sets `SSL_CERT_FILE`, add the authority's certificate to the file it names. Otherwise, save it as `ca.pem` and mount it:

1. Put `ca.pem` beside `docker-compose.yml` and run `chmod go+r ca.pem`.
2. Uncomment the mount to `/etc/cma-server/ca.pem` in `docker-compose.yml`. If the `cma-server` service has its own `volumes:` list, add the mount there as well.
3. Set `SSL_CERT_FILE=/etc/cma-server/ca.pem` in `.env`.
4. Run `docker compose up -d --force-recreate cma-server` with no `ANTHROPIC_`, `CMA_`, `SSL_CERT_`, or proxy variables set, using the stack's original `COMPOSE_FILE` value or `-f` options.